When an application calling Claude through Google's Agent Platform needs fallback behavior, that behavior has to live on the client. The client-side fallback pattern is the one to use on Claude Models on Google Cloud (Google managed), because the server-side alternative is on that offering's list of unsupported features. In a request, the unavailable server-side option is the one named `fallbacks`.